**One model, several points on the cost-to-intelligence frontier**

Does a cheaper or faster response always require a different Claude model? It does not. The Claude Platform lets one model give up some intelligence in return for lower latency and lower cost, and the setting that controls this is called effort. Because the level is chosen per request, alongside the model and the architecture, two requests to the same model can sit at different points on the frontier. Anthropic suggests trying a lower level on the current model when quality is fine and costs are too high.